`ant apply` and the SDK's create methods are the two routes for provisioning agents and environments in Claude Managed Agents. The first, which is recommended, syncs definition files kept under version control. The second uses calls such as `client.beta.agents.create` and `client.beta.environments.create` in TypeScript, and is meant for cases where provisioning has to be programmatic. A production application that takes the second route places those calls in its setup step and keeps them out of request handling.